**"@-mention Claude in this channel to activate"**

The line "@-mention Claude in this channel to activate" replaces the options under **How Claude participates**, Claude Tag's setting for when Claude replies in a Slack channel. It shows on the channel's Configure page and on the channel's page in Claude Tag admin settings until Claude has joined the channel. The same line appears for a channel shared across workspaces that all belong to your Claude organization, because Claude runs there with the organization's default settings only.